Requests to the Claude Messages API with a large `max_tokens` value risk HTTP timeouts, so the Anthropic SDKs require streaming for them. Code that only wants the finished response does not have to handle events because of this. The SDK can run the stream itself and return the full result, the same `Message` object that `client.messages.create()` would give. In Python, this pattern pairs `client.messages.stream()` with `stream.get_final_message()`.